A finance director at an investment firm supervises junior staff who do basic analysis and senior staff who build forecasts. Their material is scattered among documents filed with regulators, reports on the market and the firm's own numbers. She asks whether one AI model is claimed to span that range of work and those kinds of material.

Anthropic's Claude in Microsoft Foundry page lists financial analysis as a use case for Claude. Anthropic says Claude can handle everything from entry-level financial analysis to advanced predictive modeling, which covers the work of both groups on her team. It also says Claude connects insights across regulatory filings, market reports and internal data, the three kinds of material she named. This description is Anthropic's own statement of what Claude can do.